After a reorganization at a university research office, Grace finds that one Claude project still carries the labels of a department that has been renamed. She wants to look at what the project has now and then correct it from Python.

The labels on a project are its tags, and the Anthropic Python SDK handles them in the beta namespace `client.beta.organization.apps.projects.tags`. The method `retrieve(claude_project_id)` reads them with GET /v1/organizations/apps/projects/{claude_project_id}/tags. The method `update(claude_project_id, **params)` changes them with a POST to that same path.

```python
def retag(client, claude_project_id, **params):
    tags = client.beta.organization.apps.projects.tags
    before = tags.retrieve(claude_project_id)
    after = tags.update(claude_project_id, **params)
    return before, after
```

Each method returns `BetaProjectTags`, so `before` and `after` have the same type. The project's ID goes in as `claude_project_id` for both calls.